Explicit instructions are something current Claude models, including Claude 4.6 and later models and Claude Haiku 4.5, respond well to. In Anthropic's "Be clear and direct" principle, being explicit includes being specific about two things: the output format you want and the constraints on it. A request for a summary, for instance, can state that it should be three bullet points with no more than twenty words each. Specificity of this kind about the desired output can help enhance results.